WeInc, a website plugin for Claude listed in the Claude marketplace, comes with three included items: make-website, own-domain and put-page-online. Each is described by the kind of request it is meant for. The first covers requests for a new site, the second covers putting a site on its own address, and the third covers publishing a page that is already in the chat.